The **fingerprint comparison** and the **wrong-tunnel revocations** are steps 2 and 3 of the cleanup after an MCP tunnel domain or ID fix in Claude Enterprise. Do them when another tunnel meets at least one of these conditions:

- This install or an added host used that tunnel's ID or tokens.
- Setup ran for that tunnel.
- That tunnel lists the certificate authority (CA).

When none of the three holds, skip both steps. Step 1, revoking the correct tunnel's setup tokens, still applies.